# A tour of Claude Code interface changes, October 24 to November 21, 2025

Some Claude Code releases changed what a user sees and presses each day. This tour follows the order in which a working session meets them.

**Picking up earlier work.** The session resume screen lists previous sessions. Version 2.0.27 (October 24, 2025) gave it search and a filter for the current branch, to make navigation easier.

**Starting fresh in VS Code.** A permission mode setting for new conversations reached the VS Code extension in version 2.0.34 (November 5, 2025), letting users configure the mode a conversation begins in.

**Reading comfortably.** From version 2.0.35 (November 6, 2025), the extension followed the `chat.fontSize` and `chat.fontFamily` settings throughout its UI. A change to either one applied immediately, and no reload was needed.

**Searching for files.** The extension's respectGitIgnore configuration governs the inclusion of .gitignored files in file searches and defaults to true. It appeared in the releases of October 30 and 31, 2025, numbered 2.0.30 and 2.0.31.

**Typing a prompt.** Text that was deleted could be pasted back with ctrl-y, in the readline style, starting with version 2.0.49 (November 21, 2025).

**Approving a tool.** Permission prompts received a new UI in version 2.0.27, alongside the resume screen improvements.

The font, file search and initial permission mode settings described here are specific to the VS Code extension.